A camping gear brand labels retired lookbooks "Archived" in Microsoft Purview. The first design for keeping them out of claude.ai had a server receive every attachment and open it just to find the label, which meant handling whole files for a one-word decision.

File checks, in beta for Claude Enterprise organizations, make the parsing unnecessary. For a covered upload, Anthropic reads the file's Microsoft Purview sensitivity labels (MIP labels) and places them in the file frame, the request that goes to the organization's AI security server. Metadata and labels are in the frame even when **Send file content** is off; that setting controls only whether the content is included.

The security team can leave **Send file content** off, have the server look for the "Archived" label, and return `deny` or `allow` without inspecting the full file.